**Web domain restrictions and dynamic filtering**

Web domain restrictions are lists of allowed or blocked domains that control which sites two Claude Platform server tools can reach. The first is the web search tool, which lets Claude search the web for current information. The second is the web fetch tool, which retrieves the full content of web pages and PDF documents at given URLs. Dynamic filtering exists for both tools: Claude writes and runs code that filters the search results or the fetched content before they reach the context window.